After juggling several saved credentials, a QA lead named Bongani can't tell which account Claude Code is sending requests under. He has been opening config files and printing environment variables to guess.

The `/status` command in Claude Code answers this directly:

```
/status
```

Claude Code can choose among a named Anthropic profile (`ANTHROPIC_PROFILE`), Workload Identity Federation variables, and the active profile. When it has chosen one of these, the output has a `Profile` row naming that source, and this row takes the place of the `Login method` row. When the profile is the credential actually in use, `Organization` and `Email` rows show the account it belongs to. Bongani reads the `Profile` row to learn the source, then checks those two rows for the account.